Code that never specifies effort gets `high` on Claude Sonnet 5.5, but after an upgrade to the next Sonnet version the same code runs at `medium`. Anyone depending on the older default should try a few effort levels and then state the chosen one in the request. The newer model, on which thinking also can't be turned off because it is always on, is Claude Sonnet 5.6.